Priya runs a small web shop and wants to redo her product cards. She knows the look she wants when she sees it, but her written descriptions keep coming out vague. She would rather move some controls, watch the card change, and hand the result to Claude.

The playground plugin in Anthropic's claude-plugins-official GitHub repository is built for this. It provides a skill named `playground`, titled "Playground Builder", that creates interactive HTML playgrounds. Each playground is a self-contained, single-file explorer that lets a user do three things: configure something visually through controls, see a live preview, and copy out a prompt. To enable the skill, Priya adds the plugin to her Claude Code configuration. She then asks for a playground for her card design, and the prompt she copies out puts her visual choices into words.